**Building a status column: running vs. idle for each open run** *My admin page for Claude Managed Agents (beta) already finds open dynamic workflow runs from session events. How do I tell which ones are idle?*

Widen the filter. You already list the session's events with `types[]` set to `workflow_run.created` and `workflow_run.status_ended`, so add `workflow_run.status_running` and `workflow_run.status_idle`. For each open run, take its newest status event, which says running or idle. A run may not have a status event yet, so allow for a blank cell.

Label the column cautiously, for two reasons. `workflow_run.status_running` doesn't mean that any of the run's threads is at work. A run that was paused after an interrupt might also still show as running.